**Running Claude Managed Agents on Bedrock. Need web search. Options?**

Use AWS's Web Search Tool, which an agent can reach through Amazon Bedrock AgentCore Gateway. That is the route to take because `web_search`, the search tool built into the Claude Managed Agents toolset, isn't available on Amazon Bedrock. Keep in mind that this alternative addresses searching. The built-in `web_fetch` tool, which fetches content from a URL, is also unavailable on Bedrock. Managed Agents itself is a beta on Amazon Bedrock and is offered there for all models.